An IT administrator, Gareth, rolls out Claude Code to a department on a fixed version and updates it only occasionally. A developer asks him for the Sonnet model numbered 4.6, and Gareth needs to know whether the build that he deployed in early February 2026 includes support for it.

Support for Claude Sonnet 4.6 was added in Claude Code 2.1.45, released on February 17, 2026. A build from before that date predates the support, so Gareth compares his deployed version against 2.1.45:

```
claude --version
```

If the number is lower, the department needs a newer release. A related note came with 2.1.49 (February 19, 2026): Sonnet 4.5 with 1M context was being removed from the Max plan in favor of Sonnet 4.6 with 1M context, and users were asked to switch in `/model`.